A research assistant files a ticket saying that she cannot open a Claude.ai conversation her supervisor pointed her to. She does not remember when she tried or exactly which conversation it was.

The support administrator can look for the refusal in the Compliance API activity feed. The `claude_chat_access_failed` activity (`ClaudeChatAccessFailed`) records that a user was denied access to a Claude.ai chat conversation.

```http
GET /v1/compliance/activities?activity_types[]=claude_chat_access_failed
```

Each entry carries `claude_chat_id`, the conversation the user was denied access to, which looks like "claude_chat_01Ab...". The administrator matches the assistant through `actor` and uses the optional `created_at` field to place the attempt in time. With the chat ID in hand, the supervisor can confirm which conversation was involved. A page can hold fewer than `limit` activities while `has_more` is `true`, so the search continues until `has_more` is `false`.